**Q: If I switch on the model router for my company, how will I tell whether people use it and what it does to our spending?**

Claude Enterprise admins can follow this on a new page in Analytics, announced with the beta of Auto, the model router, on December 14, 2026. The page shows how many members and chats use Auto and which models handle those chats. It also shows how usage and spend have changed since Auto was enabled. The models that Auto routes among are Claude Haiku 5.5, Sonnet 5.5 and Opus 5.5.